**Our schema generator adds custom keywords of its own. Will Claude Opus 5.6 just ignore them, and when should we ship the cleanup?**

Don't count on them being ignored. With structured outputs or strict tool use, most keywords that aren't part of JSON Schema make Claude Opus 5.6 return a 400 error. Strip them out. `nullable` needs a replacement: an `anyOf` listing the original schema and `{"type": "null"}`.

For timing, prefer new conversations. Changing a tool's schema counts as editing earlier turns, and Claude Opus 5.6 expects conversations to be append-only. When a thinking block is sent back, the API checks that the tools before it haven't changed, and by default a failed check returns a 400 error.